Ruby code written against earlier builds of Anthropic's SDK could have needed updates after 2025-04-08. Top-level type aliases pointing to relocated classes were gone, errors followed a flatter hierarchy, and request options had new, improved signatures. Any path parameter other than the last moved into the params argument, models of deeply nested resources gained nesting, and const enums arrived. Each of these was marked as breaking in the Anthropic Ruby SDK's 0.1.0-alpha.1 release.